Mei maintains an open-source image library in a public GitHub repository. She would like automated security scans, but she worries that a serious bug found in released code would be written up where strangers can read it before she has a fix.

Her worry matches a warning in the CI documentation of the Claude Security plugin for Claude Code. The plugin's GitHub Action posts a review on each scanned pull request, and its scheduled scan writes a report in the job summary. On a public repository, a review or job summary can disclose a live vulnerability.

Where that is a concern, the documentation advises scanning locally instead of in CI. The plugin's README describes that route: the scan runs entirely inside a Claude Code session, under the user's own permissions, on the repository that is open. Mei leaves the workflow out and scans from her own session.